Should the password go in the URL? A developer at an events-catering business has `http://user:pass@proxy.example.corp:3128` in a draft, because the company's forward proxy wants a login and Claude's link to the booking tools must pass through it.

For a Claude Enterprise MCP tunnel installed with Helm, credentials stay out of that address, since both the pod spec and the Helm history store it. The preferred fix is a rule on the forward proxy that lets the tunnel stack through without credentials.

The plain address then goes in two places in `values.yaml`, one for the setup component and one for the tunnel client:

```yaml
setup:
  extraEnv:
    - {name: HTTPS_PROXY, value: "http://proxy.example.corp:3128"}
tunnel:
  client:
    extraEnv:
      - {name: HTTPS_PROXY, value: "http://proxy.example.corp:3128"}
```

Merge these into the existing file, reusing keys such as `tunnel` that are already there.